**How large is a chat attachment?**

To learn how many bytes a user's attachment takes up, look at the file metadata that Anthropic's Compliance API returns with a chat's messages. The figure describes the preferred downloadable variant of the file and is present only if known. Expect null for older uploads, those made before the size was being recorded, and write client code that accepts it. In the Get chat messages response, the value sits on each object in a message's `files` list, in the field `size_bytes`.